Fond of the results from earlier experiments, the maker of an interactive-fiction app requests access to Claude Opus 3, a model whose access is available on request. She wants its story passages to keep the mark that Anthropic applies to AI-generated text, and she guesses that the advice about randomness settings was written only for other models.

Claude Opus 3 is included. It is one of six models where a developer who needs Anthropic's text watermark should omit the sampling parameters `temperature`, `top_p`, and `top_k`. The remaining five are Claude Opus 4.6, Claude Sonnet 4.6, Claude Opus 4.5, Claude Sonnet 4.5, and Claude Haiku 4.5.

On any of the six, a non-default value for one of these parameters means the output might not carry the watermark. Her Claude Opus 3 requests should leave out all three, including any that a framework or client library sets.